Lena coordinates a university research lab. Her configuration lists group members only by long identifiers, and a professor has asked her who one of those identifiers belongs to and when that person joined the group.

Both answers are available from the membership resource itself. In the Anthropic Terraform provider, which is in public beta, `anthropic_beta_rbac_group_member` represents a User's membership in an RBAC Group and exposes three read-only String attributes. The `email` attribute holds the email of the User, which tells Lena who the person is. The `created_at` attribute is an RFC 3339 timestamp of when the User was added to the RBAC Group, which answers the professor's second question. The third, `id`, is the ID of the User. Because all three are read-only, Lena reads them from the resource and does not set them in her configuration.